**Who's allowed to start or stop PR Steward on a pull request? Does everything need write access?**

Most actions do, with one exception. For PR Steward, the agent that works on GitHub pull requests, access to the repository works like this:

* Starting or stopping it with a comment, such as `@claude steward` or `@claude stop`, takes a person with write access.
* Starting it by adding the `claude-pr-steward-watching` label also takes a person with write access.
* Stopping it by removing that label is open to any person GitHub allows to remove labels.

Removing the label is the exception, because it depends on GitHub's own permission to remove labels.